**Q: Does Claude Code's `/usage` command warn about anything?**

It does. Claude Code 2.1.299 added warnings to `/usage`, and they cover four subjects:

- max effort
- workflows
- always-on context
- large tool results

The changelog entry for that release reads "Added `/usage` warnings for max effort, workflows, always-on context and large tool results". To see whether any of them apply to you, run `/usage` on version 2.1.299 or later of Claude Code.